**`vault_ids` on a Managed Agents session (Ruby SDK)**

`vault_ids` is a parameter of `client.beta.sessions.create` in the Ruby SDK for Claude Managed Agents. It lists the vaults attached to the session. A vault stores credentials for MCP server URLs. The agent only declares each server in `mcp_servers`, with no auth, so `vault_ids` is how the session supplies the matching credentials.

```ruby
session = client.beta.sessions.create(
  agent: {type: "agent", id: agent.id, version: agent.version},
  environment_id: environment.id,
  async_tools: {type: "enabled"},
  vault_ids: [vault.id]
)
```